Imagine a refused Claude API request that set `output_config.task_budget` to a value the fallback model won't accept. With most fallback credit tokens (beta), no valid retry exists, so the request goes out again with no token; effort and speed are the only settings spared from that outcome. One kind of token lets the retry delete the rejected field, whether `output_config.task_budget`, `thinking` or `output_config.effort`, though never swap in a substitute. It comes from a request that sent `server-side-fallback-2026-07-01`.